**Fifteen chores, and a number to pick**

A freelance web developer named Tomás has fifteen unrelated cleanup jobs on a client's site. Until now he has opened several terminal windows and handed out the jobs by hand. Claude Code's agent teams can take over that coordination: a lead session assigns tasks to teammates, which are separate Claude Code instances. The feature is experimental and off by default, so Tomás first sets `CLAUDE_CODE_EXPERIMENTAL_AGENT_TEAMS=1` in settings.json or his environment.

He doesn't need one teammate per job. For 15 independent tasks, 3 teammates is a good starting point. The general recommendation for most workflows is to begin with 3-5 teammates, a range that balances parallel work with manageable coordination. His prompt can name the number:

```text
Spawn three teammates to work through these 15 cleanup tasks.
```